Saying no to a refund that written policy does not allow, without losing the customer, is what Anthropic's Small Business plugin calls "the harder case" for its ticket-deflector skill. The approach it demonstrates is to decline plainly and offer an alternative remedy, which in the invented scenario is a manufacturer warranty claim on a failing mixer. This case is worked through in the reference file `deny-refund-request.md`, part of the anthropics/knowledge-work-plugins repository on GitHub.